**The Code Modernization plugin: scope and method**

Code Modernization is a plugin in the Claude marketplace on claude.com. It provides guided modernization for any legacy codebase, meaning older software that its owners want to bring up to date. The plugin's listing names COBOL, legacy Java/C++ and monolith web apps as examples of the code it is meant for.

The work follows a structured workflow of six named stages, given in this order:

1. assess
2. map
3. extract-rules
4. reimagine
5. transform
6. harden

Specialist review agents are used alongside this workflow.

Before any upgrade, rewrite or rebuild takes place, the user receives four things from the plugin. One is an assessment. Another is an interactive map. A third is the set of business rules mined from the code, so the rules come out of the existing program itself. The last is a plan, and the user is the one who approves it.

Approval is the dividing point in the process. Once the user has approved the plan, Code Modernization carries out one of three kinds of change: an upgrade, a rewrite or a rebuild. According to the plugin's listing, the result comes "with independent proof that the new code behaves like the old." That statement is the listing's own claim about the plugin, and it concerns behavior: the modernized code is meant to be shown to act as the legacy code did.